**Why can't I just delete a runaway session and be done with it?**

**Answer:** Claude Managed Agents (beta) will not archive or delete a session that is still running, so it must reach `idle` first. Work through these steps in order:

1. Send `user.interrupt` on its own.
2. If the agent is scheduled, pause its deployment so no new scheduled run begins, or archive the deployment to end the schedule for good.
3. If a key may be exposed, rotate it at the service that issued it.
4. If workflow runs are open, send a `user.message` asking the agent to stop them, since an interrupt ends none.
5. Wait until the session is `idle`.
6. Archive the session to retain its history, or delete it once you no longer need that history.